Field inspectors call the office from construction sites with patchy connections, and the dispatcher wants signal bars beside each person's name. The developer needs a per-person rating of the connection.

The Zoom Video SDK for Web fires `network-quality-change` when network quality changes. The payload gives a `userId`, a `type` of `'uplink'` or `'downlink'`, and a `level`. The level is a number from 0 to 5, where 0 is unknown, 1 is bad and 5 is excellent. A 0 therefore should not be drawn as the worst connection, since the bad rating is 1.

```typescript
client.on('network-quality-change', (payload: {
  userId: number;
  type: 'uplink' | 'downlink';
  level: number;  // 0-5 (0=unknown, 1=bad, 5=excellent)
}) => {});
```

The events reference in the partner-built Zoom plugin for Claude, kept in anthropics/knowledge-work-plugins, documents this scale.